**The form at claude.com/form/mcp-tunnels**

Submitting a request at `claude.com/form/mcp-tunnels` is the first step before any tunnel work in the Claude Console. The request is needed because the feature behind it, MCP tunnels on Claude Platform, is a research preview. Plan for that step ahead of the rest of the setup, which covers creating a tunnel, registering a CA (certificate authority) certificate, and routing traffic to MCP servers in your private network.